Two steps in a 3D-printing shop's agent keep interfering: the slicing tool overwrites scratch files that the mesh-repair tool still needs. The developer searches for a platform switch that fences each tool run off from the others. The agent uses Claude Managed Agents (beta) with a self-hosted sandbox on the shop's server.

Anthropic does not provide that separation. Its security boundary stops at the sandbox. It secures session and work queue integrity, multitenant isolation and agent-context minimization, but how individual tool executions are isolated from each other inside a self-hosted sandbox is entirely the operator's responsibility.

Tools run with whatever permissions the process has, so the developer works on that side. They apply least privilege to the process user, mount only the directories each tool requires, and build whatever per-execution separation the shop wants into their own runtime.